**Older configurations for the task-stopping tool keep working**

A Python Agent SDK project written before the background-task-stopping tool was renamed does not have to change its configuration for the tool to be recognized. The earlier names can still be written in the `tools`, `allowed_tools`, and `disallowed_tools` options, in permission rules, and in hook matchers. Those earlier names are `KillShell` and `KillBash`, and the tool they refer to is now called `TaskStop`.

```python
from claude_agent_sdk import ClaudeAgentOptions

options = ClaudeAgentOptions(disallowed_tools=["KillBash"])
```